# Questions authors ask about detail and control in Agent Skills

An Agent Skill is a package of instructions, centered on a `SKILL.md` file, that an agent loads when the skill activates. Authors have to decide how much to write and how tightly to direct the agent.

**Should a skill document everything about its subject?**
Usually not. Concise guidance laid out in steps, paired with an example that works, tends to outperform exhaustive documentation.

**What about all the edge cases?**
If the draft is covering each one in turn, stop and consider whether most of them are better left to the agent's judgment.

**Does the whole skill need one consistent level of strictness?**
No. The right amount of specificity depends on how fragile the task is, and that varies within a skill. Most skills combine loose parts with strict parts, and each part is calibrated independently of the others.

**When is it safe to give the agent room?**
Freedom suits tasks where multiple approaches are valid and variation in the work is tolerable.

**What does a flexible instruction look like in practice?**
A code review skill is a good model. It describes the targets of the review and prescribes no exact steps for finding them. The skill asks the agent to check every database query for SQL injection (using parameterized queries), to verify that each endpoint has authentication checks, to look for race conditions in concurrent code paths, and to confirm that error messages don't leak internal details. How the agent works through the code to cover those four points is its own choice.